**I remember reading that the IBISWorld plugin for Claude draws on about a million data points. Is that the right figure?**

No, the figure is ten times larger. The IBISWorld listing in the Claude marketplace says the plugin is powered by IBISWorld's coverage of thousands of industries and 10 million data points. The listing's own pitch reads: "Turn Claude into your personal industry analyst, powered by IBISWorld's coverage of thousands of industries and 10 million data points." Both the "personal industry analyst" description and the 10 million count are claims made on the listing. The same page puts a specific number on the industry coverage in its tagline, which mentions 50,000 industries.